**Thinking titles, progress updates: same thing with two names?**

They are separate features of Claude Platform, and each covers a different moment.

Thinking titles give you a short status line to show while Claude thinks, that is, while it reasons through the problem before answering.

Progress updates belong to tool use. They are short notes that Claude writes between tool calls, covering what it found and what comes next. You show them as a status line while the reasoning stays hidden.

Choose by what the user is waiting on. For a hard question where the wait is Claude's reasoning, use thinking titles. For an agent that works through a series of tool calls, use progress updates so users can follow each step without reading the reasoning.